One match is mandatory in every Anthropic federation rule for v2.0 Microsoft Entra managed identity tokens, and another is optional. The optional one is the tenant ID: the issuer URL fixes the tenant already, so checking `tid` serves as defense in depth. The mandatory one is the `<APP_ID>` GUID, the client ID of the app registration that represents the Claude API audience. It arrives in the token as `aud`, and the rule's `audience` field has to be exactly the same value.